Omar's team keeps extended thinking off in their shared Claude Code project settings with `"alwaysThinkingEnabled": false`. For the occasional gnarly concurrency bug, he edits the file, works, and then tries to remember to revert it.

The `MAX_THINKING_TOKENS` environment variable removes that chore, because it takes precedence over `alwaysThinkingEnabled` for one session. A positive value turns thinking on even when the key is `false`. On adaptive-reasoning models the number itself is ignored, so its size makes no difference there.

It works in the other direction as well: `0` turns thinking off for the session, under the same limits as `false`. Models that always think, such as Opus 5.5, Sonnet 5.5, Haiku 5.5 and the Fable models, are unaffected, and on third-party providers adaptive-reasoning models may still think.